**`offline_access` changes how you recover a lost response**

`offline_access` is the scope that adds a refresh token to a Linked billing (beta) connection. It also decides the remedy when a code exchange response is lost and the customer is already linked. With `billing:attribution` alone, send the customer to approve the same scope again, and the exchange returns the same connection ID plus a new access token. With `offline_access` included, a repeat approval returns `invalid_grant`, so link the customer again instead: unlink them and have them link anew.